Changing the model, prompt or tools of the planner or the reviewer in the road trip planner quickstart starts with editing that agent's file, `agents/roadtrip-planner.md` or `agents/plan-reviewer.md`. New trips use the new version that `ant apply` publishes once `./agents/setup.sh` is run again. When the Claude Managed Agents resources are no longer wanted, one script archives all of them and deletes the ID file `claude-lock.json`, and that script is `./agents/teardown.sh`.